Keeping SKILL.md files short is the reason a skill in Anthropic's small-business plugin carries none of the house style's CSS or component detail. It names the specific components it uses and points to the shared file in one line: "Render the result using the house artifact style (`../../shared/artifact-style.md`)". Everything else about styling lives at that path. The rule, worded "Do not let this rule grow SKILL.md files", is the last item in the "What not to do" list of `artifact-style.md` itself.